A banner saying that a task runs only on the user's computer means the work has to continue in Claude Desktop. Tasks that run in the cloud have broader reach. Projects, scheduled tasks, previews of files Claude creates, connectors, skills and plugins, and resuming a conversation begun on another device all work on web and mobile as well as desktop, and so do starting, steering, and reviewing tasks. That shared feature list describes cloud tasks in Claude Cowork.